**Q: Is there a call that checks an external key config against our KMS in the Claude API?**

There is. The Validate External Key endpoint, listed in the Claude API's beta reference, validates an external key config against the customer's KMS (key management service):

```
POST /v1/organizations/external_keys/{external_key_id}/validate
```

Put the ID of the config you want checked in `{external_key_id}` and keep the `/validate` suffix. Without that suffix, a `POST` to the same path is the Update External Key endpoint, which partially updates the config. Validation is its own endpoint, separate from creating a config with `POST /v1/organizations/external_keys`.